The Clinical Trial Initialization Skill, part of the clinical-trial-protocol skill in Anthropic's anthropics/healthcare repository, has four tasks. First, it collects essential information from the user about the intervention, meaning the device or drug under study. Second, it creates a unique intervention identifier for file management. Third, it writes the intervention metadata to a JSON waypoint file, `waypoints/intervention_metadata.json`, which later steps use. Fourth, it confirms readiness to begin protocol development.